**Typography in the `brand-guidelines` skill**

The `brand-guidelines` skill from Anthropic's November 19, 2025 article "How to create Skills" applies Poppins to headings, defined as text of 24pt and larger, and Lora to body text. If those fonts are unavailable, it falls back automatically to Arial for headings and Georgia for body text. No font installation is required, since it works with existing system fonts, but the skill recommends pre-installing Poppins and Lora for best results.